An MCP App view, one rendered instance of the app's UI, can show up in a Claude conversation even though it never declared support for the `inline` display mode. This happens in an organization that doesn't have Claude's side panel, the panel that shows views beside the conversation. The case covers any view that names `fullscreen` and omits `inline` in `availableDisplayModes`, the list passed in the second argument of the MCP Apps SDK's `App` constructor.